Someone running Claude Code through Amazon Bedrock or Google Cloud's Agent Platform has cached prompt content held in that cloud provider's serving infrastructure. Someone authenticating with a Claude subscription, an API key or Claude Platform on AWS has it held by Anthropic and reached via the Claude API. Both cases follow one rule, that prompt caching happens on the server side where the model is served, and in both an inactive entry eventually expires.